**Reading and changing the Claude Code managed settings configuration (Go)**

An organization's Claude Code managed settings configuration is fetched with GET and updated with POST at /v1/organizations/claude_code/managed_settings/configuration. That path has no ID in it, and the Anthropic Go SDK calls need only a context and a params struct. The result type in both cases is `*anthropic.BetaClaudeCodeManagedSettingsConfiguration`. The beta methods to call are `Get` and `Update` on `client.Beta.Organization.ClaudeCode.ManagedSettings.Configuration`.

```go
var query anthropic.BetaOrganizationClaudeCodeManagedSettingConfigurationGetParams
config, err := client.Beta.Organization.ClaudeCode.ManagedSettings.Configuration.Get(ctx, query)

var params anthropic.BetaOrganizationClaudeCodeManagedSettingConfigurationUpdateParams
config, err = client.Beta.Organization.ClaudeCode.ManagedSettings.Configuration.Update(ctx, params)
```